The `inference_geo` field has a model-generation requirement on the Claude Messages API. It chooses where inference runs for a request (`"us"` or `"global"`), and Claude 4.6 and later models accept it, including `claude-opus-4-6` and `claude-sonnet-4-6`. A request that includes it while targeting any earlier model is not served with the field ignored; the API rejects the whole request with a 400 error.